**Choosing a binding type for numbers, text, bytes and booleans in Snowflake**

When a value fills a `?` placeholder in a Snowflake SQL API v2 request, its SQL type decides which binding type to name. An INTEGER or NUMBER goes as a decimal string under `FIXED`, and a FLOAT goes as a decimal string under `REAL`. VARCHAR content is a raw string under `TEXT`. Bytes are hex-encoded under `BINARY`, and truth values are written `"true"` or `"false"` under `BOOLEAN`.

```json
"bindings": { "1": {"type": "FIXED", "value": "42"} }
```

Batching an `INSERT ... VALUES (?)` calls for an array binding, whose `"value"` holds a JSON array of strings. Anthropic's claude-tag-plugins repository documents these types in its snowflake-api skill.